**Q: Claude opened a pull request for me last week and now I've got review comments. I have way too many Claude Code sessions to scroll through. Any shortcut to the right one?**

Use `--from-pr`. It opens the Claude Code session picker showing only the sessions linked to the pull request you name:

```bash
claude --from-pr 123
```

A PR number works, and so do several kinds of URL: a GitHub or GitHub Enterprise PR URL, a GitLab merge request URL, or a Bitbucket pull request URL. You didn't need to set anything up beforehand, because a session is linked automatically when Claude creates the pull request.